A senior associate has seen software edits wreck a long agreement: clauses renumbered, references pointing at the wrong paragraph, capitalized terms changed. Before letting a tool touch a client draft, she wants to know how much control she keeps and what happens to the formatting.

The README of Anthropic's claude-for-legal repository addresses both points for its contract skills running in Claude for Word. Those skills deliver their edits as tracked changes, so she goes through them one at a time and accepts or rejects each, exactly as she would with a colleague's markup. The README also states that four things are preserved: numbering, defined terms, cross-references and styles. The review step stays with her, which matches the repository's warning that a lawyer reviews, verifies and takes professional responsibility for anything that goes out.